**Building a small dashboard for our Claude batch jobs. I planned two columns, "done" and "failed." Does that match what the API reports?**

The Message Batches API is more granular than that. A Message Batch carries a `request_counts` object with five counters, so plan for five columns: `processing`, `succeeded`, `errored`, `canceled` and `expired`. Canceled and expired requests are tallied separately from errored ones, which a single "failed" column would hide.

At the moment a batch of two requests is created, the object reads:

```json
"request_counts": {
  "processing": 2,
  "succeeded": 0,
  "errored": 0,
  "canceled": 0,
  "expired": 0
}
```

Both requests are counted under `processing`, and the other four counters are 0. Note the spelling `canceled`, with one "l", when you map the keys.